The `channels` slash command is where the Zoom Rivet multi-client example, in the Zoom plugin of Anthropic's knowledge-work-plugins repository, bridges its two clients. Its handler is registered on the chatbot client but calls `listUsersChannels` on the Team Chat client, passing `payload.userId`. It maps the returned channels to names, joins them with commas and replies through `say`, giving "none" for an empty list.

```javascript
chatbotClient.webEventConsumer.onSlashCommand("channels", async ({ say, payload }) => {
  const result = await teamchatClient.endpoints.chatChannels.listUsersChannels({
    path: { userId: payload.userId },
  });

  const names = (result.data?.channels || []).map((x) => x.name).join(", ");
  await say(`Channels: ${names || "none"}`);
});
```